`text_editor_20250728` is a type value that selects Anthropic's text editor tool, which lets Claude view, create and edit text files. It goes into an entry of the `tools` list of a Messages API request on Claude Platform, paired with the name `str_replace_based_edit_tool`. Anthropic defines the tool's schema, so Anthropic's example entry is short: a type, a name and the optional `max_characters` setting for truncating large files when they are viewed.

```json
{
  "type": "text_editor_20250728",
  "name": "str_replace_based_edit_tool",
  "max_characters": 10000
}
```